# Briefing: Vulcan Technologies' regulatory work in Virginia

**Subject.** Vulcan Technologies is a Y Combinator startup (S25) that applies AI-powered analysis to government regulation. The claims below come from Anthropic's November 17, 2025 article on three YC startups that build with Claude Code, Anthropic's agentic coding tool.

**The problem.** The article describes Virginia's regulatory code as one of the most nuanced and complex in the U.S., the result of more than 400 years of buildup.

**How Vulcan got the work.** Its founders had a prototype ready for the Virginia governor's office by May 1, 2025, and established consulting firms lost the contract to them. CEO Tanner Jones said Claude was used to make the whole prototype. The work predated Claude Code, so the method was manual: scripts were copied and pasted into the web app, and methods were swapped out.

**Reported result.** By identifying redundant and duplicative regulatory requirements, Vulcan's analysis helped lower the average price of a new Virginia home by $24,000, according to Anthropic's article. The article puts the savings to Virginians at over a billion dollars annually.

**Policy follow-up.** The governor, impressed by the work, signed Executive Order 51. Under it, all state agencies must use "agentic AI regulatory review."

**What Anthropic drew from it.** The article set Vulcan, which won government contracts as non-engineers, beside the startups HumanLayer and Ambral. It concluded that technical expertise, team size and development time, the traditional barriers to building software, are giving way to other advantages. It named three: clear thinking, structured problem decomposition and the ability to collaborate effectively with AI.